A fitness-class booking bot crashes only on the one route where the developer makes Claude call the reservation function. The Python handler treats the first content item as reasoning and the second as the action, and on this route the first item is already the action.

This is expected on the Claude API. Adaptive thinking (`thinking: {"type": "adaptive"}`, where Claude determines when and how much to think) accepts forced tool use on all but certain models. Where the forced call is accepted, Claude skips thinking for that response. The content starts with the tool call and includes no `thinking` block.

Selecting blocks by `type` removes the crash. Here `response` is the result of `client.messages.create`:

```python
for block in response.content:
    match block.type:
        case "thinking":
            print(f"Thinking: {block.thinking}")
        case "tool_use":
            print(f"Tool call: {block.name}({block.input})")
```

The same loop covers unforced requests, since adaptive thinking can also skip thinking when a request doesn't need it.